The defaults for agent tools, once resolved, are described by two values in Anthropic's beta Managed Agents API. A boolean named `enabled` is the first. The second, `permission_policy`, gives the permission policy for tool execution as a `BetaManagedAgentsAlwaysAllowPolicy`, a `BetaManagedAgentsAlwaysAskPolicy` or a `BetaManagedAgentsAutoPolicy`. The object type that carries this resolved pair is `BetaManagedAgentsAgentToolsetDefaultConfig`.